**Q: Why are `model` and `product` null on every row of my Claude Enterprise usage report? I thought they were always filled in.**

They aren't. Rows from the Claude API's `GET /v1/organizations/analytics/usage_report` carry nine dimension fields, and each is populated only when you list that dimension in the `group_by[]` query parameter. The fields are `claude_tag_category` (such as `dm`), `claude_tag_user_id`, `context_window` (`0-200k`), `inference_geo` (`global`), `model` (`claude-opus-5-5`), `product` (`chat`), `rbac_group_id`, `slack_channel_id` and `speed` (`fast`).

Some grouped rows can still be null: `model`, for instance, on usage not attributed to a specific model, such as code execution. This legacy report needs a Claude Enterprise plan and a `read:analytics` key; new integrations should use `GET /v1/organizations/analytics/usage`.